**Structural refusals in `patch_artifacts.py`**

`patch_artifacts.py`, which renders patch products from `patches.json` in the Claude Security plugin for Claude Code, refuses the record with exit 1 when:

- a unit id is malformed or a status is unknown;
- `attempts` is missing on a written or declined unit, is not a whole number, or is 0 on a written unit;
- an attack path has an unknown kind or no text;
- a declined unit has no reason;
- a required `F<n>.diff` is missing or holds no `diff --git` section;
- a unit id is named that `--prepare` did not lay out in `findings/`.